The catalog team at a natural history museum keeps its specimen records and conversion scripts on an internal network, and it wants an agent to clean up those records where they already are. The team doesn't want to operate the agent itself.

Self-hosted sandboxes in Claude Managed Agents, a beta feature, match this split. A sandbox is where the agent's tools execute. Self-hosting moves it from Anthropic's cloud to the museum's own machines, so tool execution, files and network egress stay there, and Anthropic continues to run the agent.

Some data still travels. Tool inputs and outputs flow to Managed Agents on Anthropic's side, because the model has to read each result to choose its next step. If the museum later wanted the entire service on its own infrastructure, and not only the sandboxes, that is a different option named self-hosted Claude Managed Agents.